Human review is meant to build on what the automated agents find, using their findings as a starting point. Teams are also advised to keep their CLAUDE.md guideline files clear, which improves compliance checking, and to revise those files when the same review patterns keep appearing. Running the review on every non-trivial pull request and trusting the confidence cutoff of 80 or above round out the advice. These recommendations come from the README of Anthropic's Code Review Plugin and concern its `/code-review` command.